A travel-booking agent built on Claude Opus 4.6 searches flights, reads the results, and then decides whether to look up hotels. To let Claude reason in the gaps between those lookups, the developer once added an opt-in flag to his Claude API requests, and he is unsure whether it must survive the current refactor.

Reasoning between tool calls is called interleaved thinking, and the flag is the `interleaved-thinking-2025-05-14` beta. Under extended thinking (`thinking.type` of `"enabled"` with `budget_tokens`), thinking between tool calls needs a beta and works only on certain models. Adaptive thinking includes interleaved thinking without any beta, so thinking between tool calls is always possible.

As part of migrating, he deletes `interleaved-thinking-2025-05-14` from the list of betas, removes the budget, and passes these arguments in the Python SDK, with the effort level taken from his evaluations:

```python
thinking={"type": "adaptive"},
output_config={"effort": "high"},
```